**Q: Which awkward situations does the search skill in Anthropic's enterprise-search plugin plan for?**

A: It covers three edge cases. The skill, found at `enterprise-search/skills/search/SKILL.md` in the anthropics/knowledge-work-plugins GitHub repository, searches all of a user's connected tools in one query, and the seventh step of its instructions, "Handle Edge Cases," deals with these:

1. **Ambiguous queries**, where the request could mean several things. Claude is told to ask one clarifying question before searching.
2. **No results**, where nothing matches. Claude is told to report what it searched and suggest ways to retry.
3. **Partial results**, where some sources failed. Claude is told to present what the working sources returned and note which ones it couldn't reach.

Each case comes with a short example or template response.